**The chart is installed. What remains?**

Finishing `helm install` for an MCP tunnel in Claude Enterprise leaves work undone. You still need evidence that the stack connected to Anthropic, people need a way to reach your MCP servers from claude.ai, and a request has to travel the whole path. Those needs map, in order, to checking the tunnel client's connection, adding one custom connector for every server, and verifying with a tool call. Treat the domain and certificate as unconfirmed until that last stage passes, since earlier checks can't establish them.